**Q: Since the bucket is a Google Cloud resource, I assume Owner on the Google Cloud project is the role that lets me call the EFS data controls API. Correct?**

The role that counts is on the Anthropic side. The data controls API (beta) is how a platform offering Enterprise Frontier Safeguards (EFS, also beta) on Claude Models on Google Cloud (Google managed) sets an end customer's own key and bucket on their user profile. To update those settings, authenticate with the access token of a user or service account that has the admin role in your Anthropic organization. A person or a service account both qualify, provided the role is there.

If the calls come back with a 404 error, ask your Anthropic account team.